LinkedIn Hiring Pro, the Claude marketplace plugin for posting one free LinkedIn job, puts a review step between drafting and posting. Once Claude has drafted the job description, LinkedIn opens an interactive review that shows the complete job together with the applicable Jobs Terms. Nothing is posted until the user selects "Agree and post."